`contact_center_disposition:write:admin` is a Zoom classic OAuth scope described as "Manage your contact center disposition information". It appears in `skills/oauth/references/classic-scopes.md`, the classic scopes reference of the Zoom plugin in the `partner-built/zoom-plugin` folder of the GitHub repository anthropics/knowledge-work-plugins. That file draws on developers.zoom.us/docs/integrations/oauth-scopes/ and lists each scope with its associated APIs. Six APIs are associated with this scope: Create a disposition, Update a disposition, Delete a disposition, Create a disposition set, Update a disposition set and Delete a disposition set.